**Forwarding `$GITHUB_TOKEN` and other existing credentials**

Taking a token that the user already has in their environment, `$GITHUB_TOKEN` for instance, and passing it to a server is something a plugin for the Claude plugin directory shouldn't do, even in a README example. Requesting the value with a `userConfig` entry in `plugin.json` is the expected route. An HTTP hook that sends such a credential blocks the submission, while other cases are held for a reviewer as **Uses a credential from the user’s machine**.